`disableSideloadFlags` is a managed-only Claude Code key that rejects four command-line flags at startup: `--plugin-dir`, `--plugin-url`, `--agents` and `--mcp-config`. Cloud sessions are handled differently: Claude Code starts the session and ignores the server-delivered `--mcp-config` servers, with some exceptions. The key requires Claude Code v2.1.193 or later and has no effect in user or project settings files.